**Chatbase is only a website chat widget, right? We need WhatsApp and phone too.**

No, it covers more than the website. Chatbase's listing in the Claude marketplace says its agents run as live chat on a website, WhatsApp, Instagram, Messenger, Slack and email, and also as AI voice agents on the phone. So both channels you named appear on its list. When a conversation needs a person, the listing says human handoff goes through one of three places: the Chatbase help desk, HubSpot or Salesforce. These are Chatbase's own claims about its customer support platform, as stated in the plugin's marketplace entry.